According to the `clearance` skill in the `ip-legal` plugin of Anthropic's anthropics/claude-for-legal repository, a trademark clearance opinion requires two things. One is a full professional search covering TESS, state registries, common law sources, international registries, domain and social, and, where relevant, trade dress and design marks. The other is attorney judgment on likelihood of confusion, which the skill says depends on factors that a structured triage cannot fully assess.